**Wouldn't the API reject my schema if the backup model can't handle it?**

*My structured outputs request is accepted fine, so I figured every model in my fallback setup supports the schema.*

Acceptance doesn't prove that. The Claude API doesn't reject such a request up front under server-side fallback (beta header `server-side-fallback-2026-07-01`).

When the requested or a fallback model is later than Claude 5.5, the requested model may accept your schema while the API can't enforce it on the fallback model. You can then receive the refusal with no further attempt, whether or not you stream.

One cause is a schema keyword that isn't part of JSON Schema. Another is a request over the fallback model's schema limits, which are stricter on Claude 5.5 and earlier models. This applies to strict tool use as well.